**Valid entries in `inferenceCredentialHelperArgs`**

`inferenceCredentialHelperArgs` holds the arguments for the credential helper, the executable that gives Claude Desktop on 3P its inference token. Each entry must be non-empty and must be free of double quotes (`"`), percent signs (`%`) and control characters. One invalid entry is enough to stop things: Claude Desktop does not run the helper, and it tells the user that the configuration can't be used until the entry is fixed.